A dependency-upgrade bot works across 300 repositories using an MCP server for the issue tracker, and some of its tools have permission policies. Its owner wonders what the temporary workers it creates for a big job can reach.

In Claude Managed Agents (beta), those workers are agents defined by a dynamic workflow, the plan an agent writes for a many-agent run. Such an agent gets its system prompt from the workflow and runs on the session agent's model. It receives the session agent's `tools`, `mcp_servers` and skills, and the tools keep their permission policies.

Today it receives all of them, but the API doesn't promise that. A worker that needs a particular model or tool set can be created as its own agent and listed in `workflows.predefined_agents`, where it runs with its own configuration.